"During the hackathon, Claude told me several times that this or that wouldn't fit in the time available. In reality, I had plenty of time," said one winner of the Built with Opus 4.7 hackathon. "You have to know how to tell it, I'm going to try anyway." His advice was to brainstorm deeply and push back. His workflow begins in Claude Design and moves to Claude Code through a built-in button that shares the project, with the Superpowers skills framework structuring brainstorming and then planning. The speaker was Alexis Chapellier, who built Wrench Board.